A flight-rebooking agent on Claude Sonnet 5.5 retries declined requests on Claude Sonnet 5 and wants to keep the credit from each refusal. Its requests include `thinking: {"type": "between_tools"}`, and the developer is unsure what to do with that field on the retry.

Only Claude Sonnet 5.5 accepts the `between_tools` type, so the field can't be resent as it is. There are two valid edits: leave `thinking` out, or set a type that the fallback model accepts.

They differ for the fallback credit token, which the retry sends to redeem credit. The token survives only when `thinking` is left out, and only if the refused request sent the `server-side-fallback-2026-07-01` beta. The developer therefore adds that beta to the original Claude Sonnet 5.5 requests and removes `thinking` from the retry. Choosing another thinking type means the token doesn't survive.